`client.beta.sessions.events.send()` enqueues events on a Claude Managed Agents session and can be called at any time, without waiting for a particular session status. Two states are exceptions. One is `stop_reason: requires_action`, when a call is waiting on the client. The other is `budget_reached`, when the session has paused at its budget. In those states the session restricts which events it takes.